**Open** is the **Publishing** setting under which a member's Claude plugin is published to the organization's library without review. It doesn't always mean instant availability: where the organization scans what members publish, the plugin goes live after the security scan passes. Publishing exists on Team and Enterprise plans, and on a Team plan the setting is **Open** unless an Owner has changed it.